**Troubleshooting: "JSON message exceeded maximum buffer size" in the Claude Agent SDK (Python)**

**Symptom.** An agent that handles images or large data stops with this message:

```
Fatal error in message reader: Failed to decode JSON: JSON message exceeded maximum buffer size of 1048576 bytes
```

**Cause.** The error is a buffer overflow. The number in it, 1,048,576 bytes, is 1MB, which is the default value of `max_buffer_size` in `ClaudeAgentOptions`. A message larger than that limit cannot be decoded.

**Why a small file grows.** Images travel inside messages in base64 encoding, and that encoding adds significantly to their size. In the Claude Cookbook's research agent, a chart of about 200KB on disk becomes about 270KB or more once encoded, with message overhead on top. Size on disk therefore understates how much of the buffer an image uses.

**Fix.** Give `max_buffer_size` a higher value whenever the agent works with images or large tool outputs. This example raises it to 10MB:

```python
from claude_agent_sdk import ClaudeAgentOptions

options = ClaudeAgentOptions(
    model="claude-opus-5-5",
    allowed_tools=["WebSearch", "Read"],
    max_buffer_size=10 * 1024 * 1024,  # 10MB
    setting_sources=[],
)
```

**Choosing a value.** The Cookbook ties the size to the use case:

- Typical multimodal work, meaning work with images and other visual content alongside text, calls for 10MB.
- Large document processing calls for a higher value than that.
- After setting a value, watch for further buffer errors and adjust it.

**Reducing the load instead.** Before raising the limit again, check whether the full image is needed. A description or a smaller thumbnail is sometimes enough for the task.